# How to trace access changes with the Compliance API

An administrator who wants to know who gained, lost or was refused access can filter `GET /v1/compliance/activities` with `activity_types[]`.

**1. Cover Claude Code Security scan projects with two types.** A person's access being granted, changed or revoked is `claude_code_security_scan_project_member_updated`. A project being shared with the organization or made private is `claude_code_security_scan_project_visibility_updated`.

**2. Add Claude Code team memory.** `claude_code_team_memory_acl_updated` records an RBAC (role-based access control) group being added to or removed from the team-memory ACL (access control list). It differs from `claude_code_team_memory_updated`, which records an update to the team memory shared with the organization.

**3. Add files.** `claude_file_access_failed` means that a user was denied access to a file in Claude.ai, and `claude_file_viewed` means that a user viewed one.

**4. Add attributed Smart Report views.** A Smart Report is an aggregate analysis of the organization's usage, and its default rendering identifies no member. `claude_insights_report_attribution_viewed` is written when a report is viewed or downloaded with findings attributed to identified members, when a session it lists is inspected from that attributed rendering, or when an organization admin is shown which members a recommendation suggests.

**5. Send the request**, shown here with some of these types and wrapped for reading:

```
GET /v1/compliance/activities
  ?activity_types[]=claude_code_security_scan_project_member_updated
  &activity_types[]=claude_code_security_scan_project_visibility_updated
  &activity_types[]=claude_code_team_memory_acl_updated
  &activity_types[]=claude_file_access_failed
  &activity_types[]=claude_insights_report_attribution_viewed
```

**6. Page to the end.** A page can hold fewer than `limit` activities while `has_more` is `true`, so continue until `has_more` is `false`. The `activity_types[]` filter cannot be combined with `exclude_activity_types[]`.